An IT administrator, Helen, wants her company's choices about messages between Claude Code sessions to hold even when a repository ships its own shared values. A developer on her team has a smaller wish: to ignore one repository's value on his laptop without editing the shared file.

Claude Code 2.1.361 (January 6, 2027) changed two cross-session settings, `crossSessionInbound` and `isolatePeerMachines`. The second asks the user before Claude messages their sessions on other computers. After the change, managed settings and `--settings` override a repository's shared value for both, and `.claude/settings.local.json` can set that shared value aside.

Helen puts her values in managed settings. The developer uses `.claude/settings.local.json` to set the repository's value aside, or passes his own value with `--settings`.